**`download` and `retrieve_metadata` (Anthropic Rust SDK)**

`client.files().download` fetches a file's contents: it takes `FileDownloadParams`, calls `GET /v1/files/{file_id}/content`, and returns a `ByteStream`. `client.files().retrieve_metadata` fetches the file's metadata: it takes `FileRetrieveMetadataParams`, calls `GET /v1/files/{file_id}`, and returns `FileMetadata`. The two Anthropic Rust SDK methods address the same file through paths that differ only by the `/content` suffix.

```rust
client.files().download(p).await          // p: FileDownloadParams -> ByteStream
client.files().retrieve_metadata(p).await // p: FileRetrieveMetadataParams -> FileMetadata
```